"Computed from portfolio register. Verify each deadline against the USPTO/WIPO/registry of record before filing or paying." That caveat is the required last line of an IP deadline report, reminding the reader that computed dates are for reference only. At the top of the same report goes a work-product header, whose wording comes from the Outputs part of `~/.claude/plugins/config/claude-for-legal/ip-legal/CLAUDE.md`. Both requirements are instructions to Claude in the portfolio skill (`/ip-legal:portfolio --report`) of the ip-legal plugin, in Anthropic's claude-for-legal repository.